# Following one eval case from disk to the hillclimb report

Take a single case, `refund-017`, and trace it through hillclimb eval reporting, the report tooling of the Claude API skill that uses state schema v2.

**On disk.** The case begins as a line in `results.jsonl`. This harness happens to store the identifier under `prompt_id`. The built-in `adapter.load()` would accept `id` or `case_id` just as readily, because the v2 schema describes what the adapter emits and does not dictate the files it reads.

**In the adapter.** Nobody on this project listed `metrics` in `_state.json`. The built-in adapter handles the omission by taking the union of the `grade` keys and treating that as the set of metrics. If the grades use the keys `accurate` and `polite`, those two become the metrics.

**In `state.json`.** The case is now one entry in the required `examples` array, alongside every other row of the eval set. The required `metrics` array beside it records what `refund-017` and its neighbours are graded on. This file is the sole handoff: the adapter deals with the run directory, and the renderer works from the resulting state.

**In `report.html`.** The renderer builds the page, and the data embedded in it is packed differently from `state.json` in two respects. Suppose the case's transcript shares a 3 KB system prompt with other transcripts. That string meets the 1 KB threshold for repeated text, so it is stored once in `strtab`, a map that exists only in the embed. Suppose also that one tool call returned 40 KB. Since that exceeds 24 KB, the embed holds a clipped version with a pointer to the trace file.